Months ago, an online tutoring company linked its AWS account to its Anthropic organization by proving that it administers the account. Last week it set up Claude Platform on AWS in that same account, and the new Claude Platform organization isn't connected to the company's own.

A refresh of the linked cloud account handles this. Refreshing in the Verification Portal verifies the account again and links its new Claude Platform organization to yours. It is meant for cases where Claude Platform on AWS or Claude Models on Google Cloud (Anthropic managed) is set up after the account was linked.

The company can't undo the resulting link itself. Before refreshing, its team should check for reasons to wait, the same check that comes before linking an account in the first place.